Luis set his consulting firm's pay ranges some time ago and suspects the market has moved since. The firm already has a tool with market salary figures, and he would like Claude to use it. The `/comp-analysis` skill in Anthropic's HR plugin describes what happens when a `~~compensation data` connector is connected, that name being a placeholder for such a tool.

With the connector in place, the skill has Claude pull verified market benchmarks by role, level and location. It also has Claude compare the user's bands against real-time market data, which is the check Luis wants for his older ranges. Both steps depend on the connection. Without it, Claude uses web research, public salary data and user-provided context. The skill points to `CONNECTORS.md` for checking which tools are connected.